A Common Weakness Enumeration (CWE) category, a confidence rating, a severity rating and a suggested fix accompany every finding from Anthropic's Claude Mythos 5 code scans. Getting to such a report takes two steps, according to Anthropic's August 2026 description. First, an Enterprise admin turns the feature on in the admin console. After that, a user picks the repository to be scanned from claude.ai/security. The product that performs the scan and returns the findings is Claude Security.